# Who decides what for an MCP extension: questions and answers

Authority over Model Context Protocol (MCP) extensions, the optional additions to the core protocol, is split among Extension Maintainers, Core Maintainers and SDK maintainers.

**Who approves ordinary changes to an extension?**
Its Extension Maintainers do, and Core Maintainer review is not required. A stage change is the single exception, because a Core Maintainer approves it.

**Where are the Extension Maintainers recorded?**
The repository's `MAINTAINERS.md` must list at least one. Each extension must also have an associated working group or interest group, and its specification must be written with RFC 2119 keywords (MUST, SHOULD, MAY).

**Who lets a prototype into Beta?**
The author files a SEP, a proposal in the main MCP repository, with the type Extensions Track and a statement of whether the extension is meant to become Stable or be promoted to Core. Core Maintainers review it and hold final authority over inclusion. After acceptance, a PR moves the extension to `specification/beta/` in an `ext-` repository, and a Core Maintainer approves that move.

**Can the SEP be reviewed on the specification text alone?**
No. At least one reference implementation in an official SDK has to be built before review.

**Does acceptance oblige every SDK to implement the extension?**
It does not. Implementing extensions is not a condition of protocol conformance, and SDK maintainers have full autonomy over which ones they support. When an SDK does support extensions, its documentation should list which.